**Connector readiness in the smb-onboard skill**

Anthropic's Small Business plugin, published in the GitHub repository anthropics/knowledge-work-plugins, includes a setup skill called smb-onboard. During onboarding, Claude runs a "prove-value recipe", which is one real run of a skill that shows the owner a result. The skill's onboard checklist carries setup notes for two connectors, QuickBooks and HubSpot. It describes these notes as technical steps that a single connector needs before its recipe can run, and it states that they are not preferences for a vendor.

The QuickBooks note concerns an incomplete profile. When QuickBooks returns the status `profile_info_required`, the business_name or industry is missing. The checklist tells Claude to call the `quickbooks-profile-info-update` tool with the business name that the owner gave in interview question 1, and then to run `cash-flow-snapshot`. Skipping the recipe is ruled out; the missing information is collected first.

The HubSpot note concerns an empty portal. The `lead-triage` recipe ranks open leads, so Claude is told to count contacts first, with one `search_crm_objects` call that uses limit 1 and reads `total`. A total of zero means the recipe would rank an empty list. In that case Claude is to say so in one line, offer `manage_onboarding` with the action `SET_GOAL` to start HubSpot's own setup, and hold the recipe until contacts exist. The owner can instead choose to have it run on a pasted lead list.

HubSpot's `get_user_details` also returns an `onboarded` flag, but the checklist treats it only as a hint about HubSpot's guided setup. It is not the readiness test, because a portal with hundreds of contacts can still report `onboarded: false`.